**Q: New to this. What pieces make up MCP tunnel release 3.0.0 for Claude Enterprise? Is everything versioned 3.0.0?**

Only the Helm chart carries the number 3.0.0. The release has three components, and each has its own version:

| Component | Name | Version |
| --- | --- | --- |
| Helm chart | `tunnel` | `3.0.0` |
| Proxy image | `tunnel-gateway` | `v1.0.0` |
| Tunnel client image | `tunnel-client` | `v0.4.9` |

The release as a whole takes its name from the chart version, so seeing `v1.0.0` on the proxy image and `v0.4.9` on the tunnel client image is expected for 3.0.0. The chart version is written without a `v` prefix, and both image versions include one. The proxy image also runs the stack's setup component.